**A teammate says our old SSE-only MCP server can't be used with Claude Managed Agents until we rewrite it. Is that right?**

No, it still works. Claude Managed Agents (beta) falls back automatically when an MCP server supports only the SSE transport, so a rewrite isn't a precondition for connecting.

Your teammate has the direction right, though. SSE is a deprecated MCP transport, and a server used with Claude Managed Agents should support MCP's streamable HTTP transport. Choose streamable HTTP for any new server you build. For the existing one, the automatic fallback lets you use it with your agent as it stands.